`UpdateWorkspace` survives the workspace ARN constraint on Claude Platform on AWS. When an IAM policy allows `aws-external-anthropic:*` on one workspace ARN, the encryption key actions are filtered out, yet the role can use `UpdateWorkspace` to attach an encryption key to its own workspace, provided the key is already registered. Telemetry destinations show a similar exception. The account-scoped telemetry destination actions are filtered out, but a role that has a destination's ID can add its own workspace to that destination or remove the workspace from it.